**Raising the wrong number**

The translation team at a publisher shares one budget on a Claude apps gateway, and it ran dry. Farid asked for more from inside Claude Desktop. The admin, Beatriz, saw what looked like a request about Farid's personal cap and raised it, yet he remained blocked.

Her app was too old. In Claude Desktop 20.12914.0 or later, a user can click **Request more** when the shared budget of their group is used up, provided the gateway's version supports that. Admins need this version too. An earlier one shows the request as one for the user's own limit, and raising that limit doesn't help.

Beatriz updates to 20.12914.0 or later, opens **Apps gateway admin** from Claude Desktop's account menu, which shows open requests to members of the gateway's `admin_groups`, and raises the group's budget.